At a university research office, a developer is writing the help text for a grant spending portal. Researchers keep asking which grant gets charged when they use Claude inside a lab's shared project, and which when they open a separate chat or a Claude Code session.

For a Usage and Cost Analytics API report with chat and session tags, the rule depends on where the usage happened. Usage in a claude.ai project counts toward the project's tag value. Usage outside a project counts toward the value on its own chat or session. With a tag key such as `cost_code`, lab work in a project is attributed to the code set on that project, while a standalone chat is attributed to the code its author added. Grouping by `tags.claude_apps[cost_code]` applies both rules in one report. The feature is in beta for eligible Claude Enterprise organizations.